**Which project did my request go through?**

Looking at the gcloud project setting won't tell you which Google Cloud project a Python request to Claude Models on Google Cloud (Anthropic managed) used, since that setting may name another project. The `AnthropicGoogleCloud` client takes the ID from an environment variable, which you can see with `echo "$ANTHROPIC_GOOGLE_CLOUD_PROJECT"` in the same terminal. A complaint from the client that the workspace ID is missing calls for exporting both variables there once more, with your own IDs:

```bash
export ANTHROPIC_GOOGLE_CLOUD_PROJECT="my-project-id"
export ANTHROPIC_GOOGLE_CLOUD_WORKSPACE_ID="wrkspc_01AbCdEf23GhIj"
```